**MCP servers missing from a Claude Code cloud session**

A cloud session may start normally yet lack MCP servers that the server delivered through `--mcp-config`, and later updates from cloud session configuration or SDK `setMcpServers()` calls may have no effect. Some entries survive both drops, among them in-process `type: "sdk"` entries, the Slack tools of a Claude Tag session, and a self-hosted runner's repository tools from Claude Code v2.1.301 onward. This pattern is how cloud sessions apply the managed setting `disableSideloadFlags` when it is `true`.